**I finalize each streamed message when `message_delta` shows up, since it always comes just before the end. That's safe in the Claude Agent SDK, right?**

It isn't safe for a message that gets cut off. In a normal Agent SDK stream with partial messages enabled, `message_delta` comes just before `message_stop`. On a cut stream, it depends on the cause. `message_delta` arrives when you interrupt the turn, but it can be missing after a dropped connection or after a fallback to a non-streaming request. Testing only with interrupts would therefore hide the problem.

Don't wait for a `message_delta` on a cut message. Finalize on `message_stop`, which you still receive before the turn ends from Claude Code v2.1.290 (TypeScript Agent SDK v0.3.290, Python Agent SDK v0.2.164).